A mobile developer has been pasting a token by hand into his test command every time he checks an item attached to an agent session. His team uses Claude on Google Cloud (Anthropic managed), and he would like the command to fetch the credential itself.

The Google Cloud (Anthropic managed) curl example for Get Session Resource, a Managed Agents beta endpoint, does that. It runs `gcloud auth application-default print-access-token` inline and sends the resulting access token as a bearer token:

```bash
curl https://claude.googleapis.com/v1/projects/$ANTHROPIC_GOOGLE_CLOUD_PROJECT/locations/global/workspaces/$ANTHROPIC_GOOGLE_CLOUD_WORKSPACE_ID/invoke/v1/sessions/$SESSION_ID/resources/$RESOURCE_ID \
    -H 'anthropic-version: 2026-10-21' \
    -H 'anthropic-beta: managed-agents-2026-04-01' \
    -H "Authorization: Bearer $(gcloud auth application-default print-access-token)"
```

The `Authorization` header carries the gcloud token where the direct Claude API example carries an Anthropic API key. The `anthropic-version: 2026-10-21` and `anthropic-beta: managed-agents-2026-04-01` headers are sent alongside it.